The manager of a university microbiology lab hears that the desktop research app her team uses is shutting down. Months of projects live in it, and she needs to know how worried to be.

Claude Science itself is not going away. Anthropic is moving it out of the standalone Claude Science desktop app and into Claude. Access to the standalone app ends December 16, or January 8 for Enterprise, so her deadline depends on which plan the lab has. The team's projects will not be deleted when access ends. They also will not move on their own: a project reaches Claude only if the user takes action to bring it over. Her next step is to tell each person on the team that their Claude Science projects stay where they are until someone moves them.